Using Covered Models, the Claude models that require data retention, while your application for Enterprise Frontier Safeguards (beta) is under review means accepting data retention, unless your organization holds an exemption already. An organization on Legacy zero data retention can do this by letting Anthropic keep one workspace's prompts and responses, through the 30-day retention setting. After approval, visit the Console's Data retention page if you want it off, since it stays enabled until someone changes it there.